Two additions are needed before a Claude Messages API request can rely on a server-held conversation and send only new messages. One goes in the request body and the other is a header, because the capability is still in beta. The body field is `thread`, and the beta header is `message-threads-2026-08-12`. Together they enable message threads. Teams can use the beta whether they reach Claude through Claude Platform on AWS, Microsoft Foundry, the Claude API, or Claude Models on Google Cloud (Anthropic managed).